When a listener in the email-agent demo of anthropics/claude-agent-sdk-demos needs an AI agent to analyze something and hand back structured output, it awaits `context.callAgent(options)`, whose signature is `callAgent(options: AgentOptions): Promise<StructuredOutput>`. When it only needs to send a text notification, it calls `context.notify(message)`, typed as `notify(message: string): void`. The demo's UI State and Components Specification shows both on `ListenerContext`, the TypeScript object that each listener's handler receives.

```typescript
const result = await context.callAgent({ prompt, schema, model: "haiku" });
context.notify("Email analyzed");
```